# Test Plan: Evaluating a Claude Model Migration at Half Price

**Goal.** Decide whether a ticket-handling agent should move to a newer Claude model, and measure cost per ticket and accuracy fairly.

**Arms to compare.**

- A: current model, current prompts.
- B: newer model, same prompts.
- C: newer model, prompts audited against it with `/claude-api prompt-audit` in Claude Code.

**Why arm C is required.** Comparing only A and B can make the newer model look worse than it is. Anthropic's support-desk evaluation found that prompts written for Claude Opus 4.8 raised the cost per ticket on Claude Opus 5 while accuracy stayed where it was. After the audit, Claude Opus 5 beat its unaudited version on both counts: it was cheaper, and its accuracy gain was outside the noise. On the evaluation's other migration, Claude Sonnet 4.6 to Claude Sonnet 5, the audit lowered cost per ticket and held accuracy level.

**How to send the test traffic.** Nobody sits waiting on an evaluation request, so it fits the Batch API, the path that trades speed for price. Each token is billed at 50% off, cached tokens included, and results may take up to 24 hours. Evaluation runs sit beside backfills and scheduled jobs as the unattended agent work for which batching is the second-largest free cost lever, behind prompt caching.

**Limits to plan around.**

- Schedule the decision meeting with the full 24-hour window in mind, since results can arrive at any time within it.
- Batching does not combine with fast mode, message threads or Claude Managed Agents sessions. An arm that depends on one of these cannot be batched.
- Live tickets, where a customer is waiting for the reply, remain on the interactive path. Send every arm by the same path so that the batch discount does not distort the comparison.